**Can one `write:plugins` key push the same plugin to all three of our subsidiaries' Claude organizations?**

No. In the Plugins API for Claude Enterprise, keys with `read:plugins` or `write:plugins` read and write only the organization they were created in, even when several organizations are linked under one parent. Publishing to three organizations takes a `write:plugins` key from each.

Reading is the part that can cross organizations. A `read:org_audit` or `read:compliance_org_data` key created for all linked organizations can also read any linked organization that has access to the Plugins API, by passing `organization_id` on a `GET` request. Neither of those scopes grants writes, and `read:compliance_org_data` grants plugin reads only while the Compliance API is on.